Anthropic's directory is the plugin catalog on claude.ai. It is separate from Anthropic's Claude Code marketplaces, such as `claude-plugins-official`, which are catalogs that repositories define. When you add a plugin from the directory on claude.ai, that plugin reaches Claude Code through account sync.